Scores from one pass over a small eval set can shift by several points purely through sampling; one recorded case showed roughly 8 points of swing and ±6 over repeated runs. That much noise can hide or invent a gap between two configurations. For this reason, a developer searching Claude models and effort levels for a cheaper setup reads each single-run result only as a pass or a fail, and does not use it to order the model × effort cells from best to worst.